**Worked example: which stage to fix first**

Anthropic's article "The path to an AI-native SDLC: where and how to start" (December 17, 2026) charts one change that took 20 days, of which 15 were spent waiting. The waits across the software development lifecycle (SDLC) were 2 days at Plan, 2 days at Design, none at Build, 1 day at Test, 7 days at Deploy review and 3 days at Deploy release.

**Locate the longest wait.** Step 2 of the article, "Find your bottleneck", has a team map its path from idea to production and collect one to three months of data per stage. In the chart, Deploy review stands out at 7 days. The recommended measurements treat Deploy as three intervals. Review runs from a pull request (PR) being ready for review until required approvals are complete, measured from PR history. CI (continuous integration) runs from trigger to final result, with queue time and reruns counted, measured from CI history. Release runs from PR merged to live in production, measured from PR history and deployment logs.

**Confirm ownership.** The chosen stage needs a willing owner with time set aside each week. The step is meant to end with one bottleneck, an owner and a baseline.

**Set the maturity goal.** Next, the team determines its current maturity stage and its desired end state. In general terms, Crawl means people prompt, Walk means people approve, and Run means people set limits and/or policies. The chart shows Deploy review moving up one level on this scale.